**Our overnight batch jobs produce big structured datasets with Claude Sonnet 4.6 and keep bumping into the output cap. Was it ever raised?**

It was, on March 30, 2026. Anthropic raised the `max_tokens` cap to 300k on the Message Batches API for Claude Opus 4.6 and Claude Sonnet 4.6. Getting the higher cap required including this beta header:

```
output-300k-2026-03-24
```

The increase was meant for longer single-turn outputs, and structured data was one of the named uses, along with long-form content and large code generation tasks. Note the scope of that announcement: it covered the Message Batches API and those two models, and the 300k cap was unlocked by sending the header.